A property manager's assistant should offer to book a repair visit only after the tenant has finished describing the fault. The developer's workaround is to end the chat at that moment and begin a second one with a longer tool list.

The Claude beta Messages API has a `tool_addition` block, a mid-conversation directive to make a tool available. The tool is offered to the model from that point in the conversation onward. The block's `tool` field is a reference to a tool, or to an MCP (Model Context Protocol) toolset, declared in the request's `tools`.

```json
{
  "type": "tool_addition",
  "tool": {"type": "tool_reference", "name": "book_repair"}
}
```

Here `book_repair` has to be declared in `tools`. Pointing at a tool defined earlier in `messages`, or defining one inline, is possible only under the `inline-tools-2026-09-15` beta.